**Permitted use of model improvement data on Claude Free, Pro and Max**

Model improvement data, meaning the chats and coding sessions that a Claude Free, Pro or Max user (including in Claude Code with those accounts) allows Anthropic to use, serves solely to make Claude better for everyone. Anthropic does not use such personal data to contact people or to build profiles about them. It also does not use it to try to sell or market anything to them, and it does not sell the information itself to any third party.